One labeling routine can cover older chat-bundling projects and newer single-conversation projects in claude.ai. This Python SDK function takes either a classic project's ID (starting with `claude_proj_`) or the ID of a project in the new projects experience (starting with `chan_`):

```python
import anthropic

client = anthropic.Anthropic()

def set_team(project_id, team):
    return client.beta.organization.apps.projects.tags.update(
        project_id,
        tags={"team": team},
    )
```

Some projects still return `404`, such as those protected with trusted devices. The routine relies on the Admin API project tag endpoints, in beta for eligible Claude Enterprise organizations.